`GET /v1/user_profiles/{id}` is the check for one Claude Platform user profile: the retrieved profile shows whether Anthropic has an enforcement action (a restriction or a ban) open on it. To find every profile with an open action, list your user profiles and pass both `enforcement_status[]=restricted` and `enforcement_status[]=banned`. Keep in mind that on Claude Platform on AWS the enforcement fields don't always report actions.